Family trees nest deeply, and so did the tool definitions in one genealogy app: a person holds marriages, which hold children, which hold addresses, with optional fields at each level. The developer had already removed `strict: true` from the minor tools, yet the Claude API still answered `Schema is too complex for compilation.`

Claude's structured outputs have complexity limits, and the remedies are tried in order. After limiting strict tool use to critical tools, simplify the nesting, because deeply nested objects with optional fields compound the complexity. Here, people and marriages could become flat records that refer to each other by ID. If many strict tools remain, consider dividing them among separate requests or subagents, for example one for census records and one for photos. On Claude 5.5 and earlier models, such as `claude-sonnet-5-5`, also reduce the number of optional parameters.